Conflicting limits, in the `/claude-api latency-optimize` workflow, describes the case where little can be gained within the limits set for a Claude application, such as those on cost and quality, or where a latency target can't be met inside them. The workflow says so plainly and shows what relaxing each limit would buy. Those figures are measured where the testing budget allowed and labeled an estimate otherwise. The workflow never relaxes a limit on its own, because that decision belongs to the user.